**`Plugins.Get` and `Plugins.Update` in the Anthropic Go SDK (beta)**

`client.Beta.Organization.Plugins.Get` retrieves one organization plugin by calling GET /v1/organizations/plugins/{plugin_id}, and it takes a context, the plugin ID and `anthropic.BetaOrganizationPluginGetParams`. `client.Beta.Organization.Plugins.Update` modifies a plugin by sending POST to that identical path, with a context, the plugin ID and `anthropic.BetaOrganizationPluginUpdateParams`. These are beta methods of the Anthropic Go SDK, and each one returns `*anthropic.BetaPlugin` together with an error.

```go
// getParams: anthropic.BetaOrganizationPluginGetParams
plugin, err := client.Beta.Organization.Plugins.Get(ctx, pluginID, getParams)

// updateParams: anthropic.BetaOrganizationPluginUpdateParams
updated, err := client.Beta.Organization.Plugins.Update(ctx, pluginID, updateParams)
```